A frontend engineer is adding Back and Forward buttons to a table of agent sessions and first tries numbered pages such as `page=2`. The beta List Sessions endpoint for Claude Managed Agents on Amazon Bedrock uses cursors instead. A cursor is an opaque string beginning with `page_`, taken from a previous response and sent back unchanged in the `page` query parameter. Each response can carry two:

- `next_page` leads forward, and it is null or omitted when no more results remain.
- `prev_page` leads backward, and it is null or omitted on the first page.

```
GET /anthropic/v1/sessions?page=<cursor from next_page or prev_page>
```

She disables a button whenever its cursor is unavailable, and her code checks for both a null value and a missing field.